**Q: Experienced with declarative APIs, new to Claude Tag. What are the footguns when writing a Bundle's plugin list?**

Two come from the replace behavior of the update in the Claude Tag API (beta, Claude Enterprise organizations only).

The first is stale data. Any plugin missing from your request is removed from the Bundle, even one that was added in claude.ai after you read the list. Read the Bundle's plugins freshly, add or leave out the ID that you want to change, and send the full list.

The second is the empty list, which removes every plugin from the Bundle. Check that your code hasn't produced one by accident, because the API can't add some removed plugins back, such as a plugin that's limited to a group of members.